Marta runs a tutoring app whose agent keeps notes about lessons. She started a cleanup of those notes, and every time she checks on it, the token numbers are different from the last check. She wonders whether the figures are unreliable.

The numbers are moving because the job is still working. Her cleanup is a dream in the Claude API's Dreams API, a beta enabled with the `dreaming-2026-04-21` header, which reorganizes a memory store based on past sessions. When a dream's `status` is `running`, it is reading its inputs and writing its result, and its `usage` token counts update throughout that status. Any figure read at that point is a partial tally. The counts stop changing once `status` is `completed` or `failed`. To follow what the dream reads and writes meanwhile, she can stream the events of the session named in `session_id`.